# Headers and responses through an MCP tunnel proxy

The proxy in a Claude Enterprise MCP tunnel treats the two directions of traffic differently. Requests lose certain headers on the way to the MCP server, while the server's response comes back unchanged. Several failures follow from that design.

On the request side, the proxy strips `Cookie`, `Forwarded`, `X-Forwarded-*`, `X-Real-IP`, and similar headers, and it inserts no forwarding headers of its own. The `Host` header carries the host and port of the route's internal URL, the address at which the route reaches the server. A server that derives its public URL from `Host` or from forwarding headers therefore needs the tunnel hostname written into its own configuration.

That same `Host` value explains status 421. A server that answers 421 is refusing the header. For a route whose internal URL points at `docs-mcp.example.corp:8080`, the fix is to add `docs-mcp.example.corp:8080` to the server's allowed hosts.

Redirects pass through in the same way as any other response. When the server answers 301, 302, 307, or 308, the connector URL (the address used when adding the connector) should be changed to hold the final path. A trailing slash counts as part of that path and must be included if the final path has one.

Both cases appear in the proxy's log as `request completed` with the status in question. Because the status originated at the MCP server and the proxy only returned it, the correction belongs in the server's settings or in the connector URL.